"Usually" is the most that can be said about whether a Claude Tag request keeps its Bundle credential when a permitting domain rule also matches it. Most of the time the credential is attached, but a Slack channel with channel-only access is one example of a channel where the request can be sent without it. For Claude Enterprise administrators using the beta Claude Tag API in an Anthropic-hosted environment, the guidance follows from that risk: check whether a credential covers the requests first, and if it does, leave out the allow entry.